# Worked example: following an Auto mode review through an LLM gateway

A developer uses a Code session in Claude Desktop in Auto mode, where a safety check blocks actions it judges risky. The organization routes traffic through an LLM gateway, and the model provider behind it reviews the actions. Four parts must cross the gateway unchanged.

**Outbound.** The request carries a beta value in a header:

```
anthropic-beta: dangerous-tool-use-2026-10-15
```

That value comes from newer versions of Claude Code. A colleague on an older version sends this instead:

```
anthropic-beta: dangerous-tool-use-2026-09-03
```

Each request has one or the other, so the gateway accepts both. The second outbound part is the `safeguards` field at the top level of the request body.

**Inbound.** The other two parts come back, in places that depend on the response type:

| Part | Streaming response | Non-streaming response |
| - | - | - |
| `safeguard_results`, which holds the verdicts (the provider's decisions) | `delta` object of the `message_delta` event | Top level |
| `id` of each `tool_use` content block | `content_block_start` events | `content` array |

**A fault.** Suppose the gateway rebuilds `message_delta` events and leaves out `safeguard_results`. No verdict reaches the session. Until February 16, 2027, Claude Code's built-in safety check can take over, and it's also the reviewer on devices where the provider's review is off. It sends its own requests through the same gateway, which the organization pays for like its other usage. That fallback is gone after the date.

**Scope.** A colleague working in the Claude tab in **Manual** mode sends the same parts as the developer's Auto mode session.